**Q: Memory stores in the Anthropic TypeScript SDK: is archiving just a flag on delete?**

No. Archiving and deleting are two separate methods on the beta resource `client.beta.memoryStores`, with different verbs, paths and return types.

`delete` sends DELETE /v1/memory_stores/{memory_store_id} and returns a `BetaManagedAgentsDeletedMemoryStore`. `archive` sends POST /v1/memory_stores/{memory_store_id}/archive and returns the store object itself, typed `BetaManagedAgentsMemoryStore`. If your code handles both results, account for the two types.

The arguments look the same in both cases: the memory store ID first, then a params object.

```ts
// -> BetaManagedAgentsDeletedMemoryStore
client.beta.memoryStores.delete(memoryStoreID, { ...params });

// -> BetaManagedAgentsMemoryStore
client.beta.memoryStores.archive(memoryStoreID, { ...params });
```